Different teams in an investment firm work with different Claude products. A firm building its own agents uses the Claude Agent SDK, a software development kit, while its research group pairs Claude Enterprise with financial-data connectors. For investment and operations staff, the products are the Claude app and Claude for Microsoft 365, and anyone writing code uses Claude Code. Anthropic lays out this mapping in its guide "The AI investment firm," in Chapter 16, titled "The Claude stack on the buy side."